**Choosing where to host an MCP Server Card**

Any unreserved URI can serve an MCP Server Card, the metadata document that lets Model Context Protocol (MCP) clients learn about a remote server before connecting. Several cards can be gathered by an AI Catalog, which handles domain-level discovery and either links to or embeds them. For media types, catalog format, and CORS and caching guidance aimed at browsers, the extension repository's `docs/discovery.md` is the reference. When picking a path, the one SEP-2127 (Final, created 2026-01-21) recommends and reserves is:

```
<streamable-http-url>/server-card
```